The back-office app of an auction house has a hard-coded list of Claude roles that went stale in spring. Its developer wants the list fetched live, plus a way to refresh a single entry when someone clicks it.

Two Admin API reads cover this for a Claude Enterprise organization, and both take an Enterprise Admin API key with the `read:members` scope. `GET /v1/organizations/rbac_roles` returns the organization's custom roles, and `GET /v1/organizations/rbac_roles/{rbac_role_id}` returns one by ID. In Python:

```python
client = anthropic.Anthropic()

roles = client.beta.organization.rbac_roles.list(limit=20)
for role in roles:
    print(f"{role.id}: {role.display_name}")

role = client.beta.organization.rbac_roles.retrieve("rbac_role_01CdEfGhIjKlMnOpQrStUv")
print(f"display_name: {role.display_name}")
```

Listed roles are objects of type `rbac_role` with `id`, `display_name`, `created_at` and `updated_at`. The app can show `display_name` to staff and pass `id` to the single-role call. The endpoints are read-only.